**Commands in the October 2024 text editor tool**

*I'm reading old agent logs from late 2024 and trying to recognize the file operations. Which commands could Claude issue through the text editor tool at launch?*

At its initial release on October 22, 2024, the tool was `text_editor_20241022`, introduced with Claude Sonnet 3.5 (now retired). It gave Claude the ability to view, create and edit files through five commands:

- `view`
- `create`
- `str_replace`
- `insert`
- `undo_edit`

Those five are the ones to look for in logs from that period. Newer logs will differ in one respect: `text_editor_20250429`, released on April 29, 2025 for Claude 4, removed `undo_edit` while keeping the other four commands.